Getting Google Cloud tokens onto sessions' requests takes a step on claude.ai as well as a secrets file entry on the self-hosted Agent Proxy for Claude Code. Someone who can manage the whole organization creates a new custom connector in a Claude Tag bundle, while a self-hosted environment has an unrevoked, unexpired Agent Proxy key. The entry's hosts go in **Allowed websites**. Under **Credential type**, the **Self-hosted agent proxy** group holds the type that matches the entry, and that type's field is completed before clicking **Connect**. The proxy needs a restart first, whenever the `gcp_access_token` or `gcp_id_token` entry is new or edited.